**Briefing: the command-development skill**

**What it is.** The command-development skill, version 0.2.0, belongs to the plugin-dev plugin in claude-plugins-official, a GitHub repository published by Anthropic. It gives guidance on building slash commands for Claude Code.

**Its subject.** A slash command is a frequently used prompt that has been saved as a Markdown file. When the command is invoked in an interactive session, Claude executes that prompt.

**When it applies.** The skill's own description lists the requests that call for it. Among them are "create a slash command", "add a command", "write a custom command", "define command arguments" and "organize commands". It also applies when a user needs help with how a command is structured, with YAML frontmatter fields (the configuration at the top of a command file), with dynamic arguments, file references or bash execution, or with interactive commands that use AskUserQuestion.

**A note on formats.** The skill opens with a notice that `.claude/commands/` is a legacy format. For new skills it directs authors to the `.claude/skills/<name>/SKILL.md` directory format and points to the `skill-development` skill, which covers that preferred layout. The notice adds that "Both are loaded identically — the only difference is file layout." The choice between the two formats thus affects how the files are arranged and not how they are loaded.